**Q: First time adding tools to Claude. What do I need to define for a weather lookup, and what happens if a user asks about three cities at once?**

What you are building is a custom tool on Claude Platform. You define it with three things: a name, a description and an input schema. Claude doesn't execute it. Claude asks to call the tool, your code runs the lookup, and your code returns the result.

For three cities, parallel tool use comes into play: Claude can call several tools in one response. Write your handler so that it processes every call in the response instead of assuming there is only ever one.